A turn that ends early can be picked up again in two ways that the Anthropic TypeScript SDK introduced on 2026-12-22, in version 1.25.0. The threads feature became able to take a turn's token and resume the turn from it. For resumption handled at the middleware layer, the release supplied `betaAutoResumeMiddleware`, which continues a turn after it has stopped early.